Both `claude.googleapis.com` and `anthropic-managed-claude.cloudpartnerservices.goog` belong on every project that calls Claude Models on Google Cloud (Anthropic managed), the Claude API run by Anthropic. They do different work:

- `claude.googleapis.com` serves the API and defines the IAM permissions. Without it, calls fail.
- `anthropic-managed-claude.cloudpartnerservices.goog` is the Marketplace service that attributes the project's usage to your subscription.

Enabling is a one-time action per project, and it requires permission to enable services on that project.